**URL mode elicitation for OAuth flows in MCP**

URL mode elicitation, which sends a user to an external URL, enables a Model Context Protocol (MCP) server to act as an OAuth client to third-party resource servers. In specification version 2026-07-28, this authorization with external APIs is separate from MCP authorization, the OAuth flow between the MCP client and the MCP server. One limit is strict: MCP servers MUST NOT rely on URL mode elicitation to authorize users for themselves. URL mode dates from the `2025-11-25` version and may change in future revisions.